**Running a `.ps1`, `.cmd`, or `.bat` file from a PowerShell hook**

To make a Claude Code command hook execute a quoted path in PowerShell, prefix the path with `&` and add `"shell": "powershell"`. This works for `.ps1`, `.cmd`, and `.bat` files and for a `.exe` with a variable in its path. Write each environment variable in the `$env:CLAUDE_PROJECT_DIR` style, but don't rewrite `$HOME`. These steps clear the error `PowerShell started no program`, which appears when PowerShell prints a `command` made only of quoted strings.

```json
{
  "type": "command",
  "shell": "powershell",
  "command": "& \"$HOME\\tools\\guard.cmd\""
}
```